`principal.issuer` shows an `oauth_exchange` assertion callback what kind of caller created a session on a self-hosted Claude Managed Agents server. The callback is the HTTP endpoint you build to sign assertions for short-lived model gateway tokens. For the server API key, the issuer is `cma` and the subject is `server`:

```json
{ "issuer": "cma", "subject": "server" }
```

For a single sign-on caller, the issuer is that caller's `issuer_url`, and `subject` holds the caller's subject:

```json
{ "issuer": "https://login.example.com/oauth2/default", "subject": "00u1a2b3c4d5e6f7g8h9" }
```